**Three files compared: problem.md, notes.md and proof.md in a /math-proof:solo run**

A run of the solo skill from Anthropic's math-proof plugin for Claude Code keeps three files in its run directory, called DIR. Each has a different job and a different reader.

| File | Role | How it is filled |
|---|---|---|
| DIR/problem.md | Authoritative text of the problem | Copied byte for byte with `cp` from a problem file, or written exactly from the text given, with nothing added, removed or reworded |
| DIR/notes.md | Claude's working notes | Appended to throughout the run |
| DIR/proof.md | The deliverable | Written when the problem is resolved or has been taken as far as Claude can take it |

The notes serve Claude across messages. According to the skill, every message has a limited output allowance that private reasoning also draws on, and that allowance is much smaller than a hard problem warrants. If a whole message goes to reasoning with nothing written, it is cut off, and only what has been written is guaranteed to reach the next message. Claude is therefore told to treat unwritten reasoning as lost.

The proof serves someone else: a referee who reads proof.md alone and cannot open any other file, the notes included. For that reason the skill requires proof.md to be self-contained, with every argument that the solution depends on written out in full. A lemma proved in notes.md has to be proved again in proof.md if the solution uses it. Incomplete work still gets written up, since the skill states that "A partial answer is much more useful than none."